The "Financial Analyst" agent created by this Anthropic Python SDK call holds two skills of different types in Claude Managed Agents (beta). The first entry is Anthropic's pre-built Excel skill, named by its short name. The second is a custom skill from the workspace, named by its `skill_*` ID and set to `latest`. The agent runs on `claude-opus-5-6`.

```python
agent = client.beta.agents.create(
    name="Financial Analyst",
    model="claude-opus-5-6",
    system="You are a financial analysis agent.",
    skills=[
        {"type": "anthropic", "skill_id": "xlsx"},
        {
            "type": "custom",
            "skill_id": "skill_01AbCdEfGhIjKlMnOpQrStUv",
            "version": "latest",
        },
    ],
)
```